Field reps at a medical supplies distributor ask product questions in a group chat and refuse to switch to a form. Their sales operations manager wants answers handled systematically without moving anyone.

Asana kept the chat. As described in Anthropic's September 29, 2026 article on Asana's human-agent teams, product questions from sellers and customer success staff still go to a shared Slack channel, because that is the simplest place for the field to ask. The handling works like this:

1. An Asana app in the channel turns each question into an Asana task.
2. An AI agent picks up the task.
3. If approved guidance exists, the agent replies with source links.
4. If there is no approved answer and the question points to a gap in the product, the agent creates a task in the product team's intake project and adds it to the backlog.